**How to take a Playwright screenshot of Canopy**

These steps are the instructions given to the coding agent in the Canopy build plan (`prompts/canopy/BUILD_PLAN.md`), which specifies a JIRA-like project management app in Anthropic's archived riv2025-long-horizon-coding-agent-demo repository.

1. Start the dev server in the background. The plan marks this as critical, because the server must be running before Playwright can screenshot the app.

```bash
pnpm dev &
```

2. Wait until Vite is ready. The signs to look for are "VITE ready" or "Local: http://localhost:6174". No screenshot should be attempted before then.

3. Choose a file name. Screenshots are organized by issue under `screenshots/issue-$ISSUE_NUMBER/`. Each name is descriptive kebab-case that says what the image shows, followed by a short unique hash from `$(date +%s | tail -c 7)` or something similar. One example from the plan is `screenshots/issue-87/homepage-initial-a1b2c3.png`.

4. Create the folder and capture the page with the Playwright CLI.

```bash
mkdir -p screenshots/issue-$ISSUE_NUMBER && npx playwright screenshot http://localhost:6174 screenshots/issue-$ISSUE_NUMBER/<name>-<hash>.png
```

5. Add a flag when the default capture is not what is needed. A different viewport takes `--viewport-size="1280,900"`, and a full-page capture takes `--full-page`.

```bash
mkdir -p screenshots/issue-$ISSUE_NUMBER && npx playwright screenshot --full-page http://localhost:6174 screenshots/issue-$ISSUE_NUMBER/<name>-<hash>.png
```

6. View the result by using the Read tool on the `.png` file.

If Playwright fails to connect, the plan's troubleshooting step is to check that the dev server is actually running.